**I'm new to HubSpot. Why is an extra deal such a big problem? Couldn't I just tidy it up later?**

Tidying up is the hard part. The gotchas reference for `crm-autopilot`, the CRM skill in Anthropic's small-business plugin, says duplicate deals are very hard to untangle in HubSpot. It gives three reasons: they split the activity history between two records, they confuse reporting, and the owner usually notices only weeks later, when a forecast looks wrong. That is why the skill tells Claude never to create a deal on the owner's behalf when the right one can't be resolved, and to ask which existing deal to use or whether to skip logging.